**Deleting External Storage with AWS credentials**

AWS credentials take the place of a bearer API key when the delete request goes to an AWS host. In curl, `--aws-sigv4` signs the request, `--user` supplies the access key ID and secret access key, and a workspace ID travels in its own header:

```bash
curl https://aws-external-anthropic.$AWS_REGION.api.aws/v1/organizations/external_storage/$EXTERNAL_STORAGE_ID -X DELETE -H 'anthropic-version: 2026-10-21' -H 'anthropic-beta: efs-2026-10-01' --aws-sigv4 "aws:amz:$AWS_REGION:aws-external-anthropic" --user "$AWS_ACCESS_KEY_ID:$AWS_SECRET_ACCESS_KEY" -H "x-amz-security-token: $AWS_SESSION_TOKEN" -H "anthropic-workspace-id: $ANTHROPIC_AWS_WORKSPACE_ID"
```

This is the form that the beta Delete External Storage endpoint takes on Claude Platform on AWS.